**`worker`, `poller` and `toolRunner`: self-hosted building blocks (Anthropic TypeScript SDK)**

`client.beta.environments.work.worker({ ... })`, `client.beta.environments.work.poller(...)` and `client.beta.sessions.events.toolRunner(...)` are the three beta building blocks in the Anthropic TypeScript SDK for serving managed-agents sessions from a self-hosted environment. The first is the full worker. The second only polls for work items, and the third is the session tool runner, which executes the tool calls a session is waiting on. You can drive the poller and the session tool runner directly in place of the worker when you want to observe each tool call or manage the work lifecycle yourself.